The head of science at a secondary school is uneasy about colleagues asking an AI to invent explanations out of thin air. She would prefer that drafts begin from material that people who know the subject have already reviewed.

The Oak National Academy connector for Claude is aimed at that concern. According to Oak's listing in the Claude marketplace, Oak's content is written and quality-assured by subject experts, "so Claude can work from a solid curriculum base rather than generating material from scratch." The listing sums this up as "Made by teachers, for teachers."

Her colleagues would connect Oak using "Add to Claude." The quality assurance Oak describes covers Oak's own resources. Claude will not always draw on them, its outputs are not endorsed by Oak, and the listing asks users to check carefully what they create.